Every Monday, Tomás sets a calendar reminder to check whether his program's shared credit is close to running out. He owns one organization in Claude for Government and worries about being caught off guard mid-project. He also wonders who would be warned about a sister organization that currently has no owner.

Claude for Government sends low-balance alerts by email. When the balance of a billing account, the pool of credit an organization is linked to, runs low, alerts go to the organization's owners, so Tomás receives them for his own organization. For an organization with no owners, the alerts are emailed to tenant administrators instead. The warning matters because an account that runs out of balance stops usage on self-managed seat tiers in every organization on that account.